**Telling users what a text box is for**

A technical writer named Hana added a text box to a pane in her Claude Code mod (a plugin that draws interface in Claude Code). Colleagues stare at the blank line, unsure what to type or what Enter will do.

Four props of the `Input` element make up that line:

- `label` is the text in front of the field, and the terminal adds `: ` after it.
- `placeholder` is dim text that appears while the field is empty.
- `value` is the text the field begins with.
- `submitLabel` is the word after `⏎` that names what Enter does.

```javascript
Input({
  key: 'new-note',
  label: 'Note',
  placeholder: 'Type a note and press Enter',
  value: '',
  submitLabel: 'add',
})
```

The terminal draws this as `Note: Type a note and press Enter ⏎ add`. Hana leaves the colon out of her label, and the empty `value` lets the placeholder show.